**Decision guide: what the enterprise-search `search` skill tells Claude to do when conditions vary**

The `search` skill belongs to Anthropic's enterprise-search plugin in the anthropics/knowledge-work-plugins GitHub repository. It searches across connected sources, meaning MCP-connected tools such as chat, email, cloud storage or a project tracker. The questions below lead to the skill's instruction for each condition.

**Is only one source connected?** Go ahead with the search. Claude is told to still provide useful results from that one tool.

**Is the query time-sensitive?** If so, recency is to take priority in the ranking of results. Phrases such as "this week" or "last month", and specific dates, count as recency signals.

**Does the search fall into an edge case?** The skill defines handling for three: a query that is ambiguous, a search that finds no results, and partial results where some sources failed.

**Did the search come back empty?** Claude is to report the query and the sources it covered, then offer ways forward, using this template:

```
I couldn't find anything matching "[query]" across [list of sources searched].

Try:
- Broader terms (e.g., "database" instead of "PostgreSQL migration")
- Different time range (currently searching [time range])
- Checking if the relevant source is connected (currently searching: [sources])
```

Each suggestion adjusts a different part of the search. The first widens the vocabulary, the second changes the dates, and the third checks whether the tool holding the answer was included at all. The template also shows the user the time range and the sources currently in use.